**Can I shut down the process that hosts my tool functions once I've migrated to Claude Managed Agents?**

Keep it running. Claude Managed Agents (beta) runs the agent loop on Anthropic's infrastructure, but a custom tool's function still executes in your own process, as it did under the Claude Agent SDK. The difference is who triggers it. The Agent SDK dispatches functions defined with `@tool` (TypeScript: `tool()`) automatically. With Managed Agents, your client does that job: it reads the session's events, spots each `agent.custom_tool_use` event, runs the function, and explicitly sends the output back as a `user.custom_tool_result` event. The agent definition holds only the tool's declaration, a `{"type": "custom", ...}` entry, and none of its code.